A product catalog tool passes Claude links to item photos, and a manual summarizer refers to documents stored through Claude Platform's file feature. Neither approach carries over to `bedrock-runtime`, the Amazon Bedrock endpoint for `InvokeModel` and `Converse`. PDF support does exist there through both APIs; the limit concerns how the content is supplied. The two unsupported input sources are URL sources (for images and for documents) and the Files API.